Some practices are neither mentioned nor contradicted by a company's privacy policy. The processing can be defended as things stand, although adding language would make the position cleaner. During a sweep, which compares the team's saved privacy outputs with the policy, the policy-monitor skill of the privacy-legal plugin in anthropics/claude-for-legal sorts this silent-but-not-conflicting case under the heading ADVISABLE update, as distinct from a REQUIRED one.